**What the Files.com MCP connector is for**

The Files.com MCP connector is an integration that brings a user's Files.com site into Claude. Its Claude marketplace listing names five things that it makes easy to do with business-critical files: find them, access them, upload them, organize them and share them. The listing says that all of this happens "directly from your AI workflow".